**Q: I've been on call for years and I'm wary of tools that lock onto their first theory. What does Claude do when diagnosing in the On-Call Kit, and what happens if I disagree?**

Diagnosis in Anthropic's On-Call Kit is handled by the `triage` skill, a markdown instruction file. It tells Claude to classify the symptom, load the matching reference file, check `lessons.md` (the record of what past incidents taught) for known causes, and post a grounded diagnosis with evidence links.

Disagreement is a built-in step of the kit's incident loop. If you push back and ask whether it could be something else, the loop has Claude check your new hypothesis against the data and report back either way. You then decide on the fix.